**Worked example: an agent for a product's customers**

Suppose a founder runs Anthropic's launch-your-agent skill and says that customers will use the agent inside the founder's own product, and that it should remember each customer. The interview maps these statements onto Claude Managed Agents primitives.

*Access.* The founder's app calls the Claude Managed Agents API, with one session per user or per job. Each end user has a vault for credentials, marked with `metadata.external_user_id`. Webhooks report completion. The product's own UI is responsible for streaming events, showing outputs and surfacing the confirmations produced by the `always_ask` permission policy.

*Memory.* Per-customer memory means one memory store per end user or customer, attached per session, which pairs with the vault-per-user pattern. If the founder also has reference material that the agent should always consult but never alter, it goes in a second store marked `read_only`, which the skill calls cheap insurance against prompt-injection poisoning. A session then carries the customer's store and the reference store, two in all, against the skill's stated limit of 8 per session. Each store may hold up to 10,000 memories, kept as small, focused files. Should the founder expect memory to grow messy, Dreams consolidation, a research preview, becomes a roadmap note.

*Shape.* One job with one context stays a single agent, which is the skill's default. A `multiagent` coordinator plus roster would come into consideration only for genuinely separable specializations with different tools, credentials or models per role, for fan-out over many independent items, or for an escalation tier. That design is bounded at depth 1, 20 roster agents and 25 threads. The founder would build the most valuable subagent first and add the coordinator after at least one subagent works alone.